An architecture firm built a minimal container image for its floor-plan agent and left out the language interpreters. The developer reasoned that the agent had always found them when it ran on Anthropic's machines, so the platform must supply them.

What supplied them was the cloud environment of Claude Managed Agents (beta). There, each session gets a fresh Linux container with common languages, databases, and utilities already installed. The firm's image is for a self-hosted sandbox, where its own worker program carries out the agent's bash and file tool calls, and such a sandbox contains only what the worker provides. None of the cloud sandbox's preinstalled runtimes and packages come along. The developer should list every interpreter, utility, and package that the agent's commands depend on and provide them on the worker. A cloud environment remains the option that needs no such inventory.